**A Bash command refused despite a matching allow rule**

A matching allow rule stopped guaranteeing that a Bash command with `$`, `~` or similar syntax would run. From Claude Code 2.1.359 (January 5, 2027), such commands were checked anyway and could be turned down. Writing an exact rule for the entire command is the way to bypass that check. This behavior belongs to auto mode as it runs in the GitHub Action and in SDK apps.